**One code's bill jumped last month and I'd like to find which days did it, without wading through every other code. How?**

Two changes to a Usage and Cost Analytics API request help. A project or project tag filter restricts the report to the rows for one project or one code. Setting `time_bucket_width` to `1d` gives each day its own rows, as in this Python request:

```python
import anthropic

client = anthropic.Anthropic()

rows = client.beta.organization.analytics.cost.list(
    starting_at="2026-11-01T00:00:00Z",
    ending_at="2026-12-01T00:00:00Z",
    group_by=["claude_project_id", "tags.claude_project[cost_code]"],
    time_bucket_width="1d",
    limit=1000,
)
```

A filtered report and a daily report can each cover up to 31 days. Shorter time buckets and other dimensions fall under separate limits. Reports by project and project tag are in beta for Claude Enterprise organizations with access to project tags.